**`idle_prompt` (Notification type)**

`idle_prompt` is a matcher value for the `Notification` hook event in Claude Code. In a terminal or background session, it fires about 60 seconds after Claude finishes responding, provided you haven't typed since and no background agent, such as a background subagent, is still running. Claude Code doesn't send it while waiting for a claude.ai usage limit to reset. When that wait ends on its own, one of the `quota_auto_resume_*` types fires instead.